"Building on the Claude Platform: Claude Fable 5 and model orchestration patterns" is an Anthropic webinar that shows how the advisor pattern runs on the Claude Platform and presents eval results on intelligence and cost. In that pattern, Claude Fable 5 sets the strategy and a smaller, cheaper model does the work. The intended audience is Heads of AI, platform engineering and architecture leaders who own model strategy and internal evals, and developers building agents and orchestration on the API.